**tau2-bench retail: Anthropic's measurement setup**

tau2-bench retail, as Anthropic measured it, meant the retail domain's 114 conversational tasks run on the public harness against the Claude API. Claude Haiku 4.5 played the simulated user and Claude Sonnet 5 served as the natural-language judge. Cost per task adds the agent's tokens and the simulated user's tokens at list prices; the judge's tokens are left out. The agents tested were earlier models, Claude Opus 5 and Claude Sonnet 5.